**Q: I remember CCPA giving 45 days for a DSAR and GDPR giving a month, both extendable. Is that what the privacy-legal plugin's currency file has too?**

Yes. For DSAR (data subject access request) responses, the Privacy Currency Watch in the privacy-legal plugin of Anthropic's claude-for-legal repository, last verified on 2026-05-10, gives CCPA as 45 days plus a 45-day extension with notice, and GDPR as 1 month plus a 2-month extension. Those two windows do not carry over to other US states. The file says other states vary, so the specific state's window must be verified, and it warns that the plugin's defaults may be out of date for the newest states.